Collecting `toolUse` parts and routing a single tool name to its function are separate jobs in the Python notebook for the Claude Academy course "Claude with Amazon Bedrock". Routing belongs to `run_tool`, which has one branch each for `get_current_datetime`, `set_reminder` and `add_duration_to_datetime`. Gathering the `toolUse` parts falls to the function that follows it in the notebook, whose name differs by one letter: `run_tools`.